**Q: To fork a session in my object store, isn't a plain `CopyObject` to a new key the same as what the Agent SDK does?**

No. In the TypeScript Claude Agent SDK, `forkSession({ sessionStore })` transforms the transcript instead of duplicating its bytes. It reads the entries of the original session from your `SessionStore` adapter, rewrites each `sessionId` field, remaps the message UUIDs, and then appends the changed entries under a new key.

A `CopyObject` call, or any other copy made at the adapter level, would leave those fields untouched, and the resulting transcript would still point to the old session ID. For that reason the SDK avoids such a shortcut, and a raw copy you make yourself would have the same defect.